`exec`, `exec_kill` and `exec_list` are the execution tools provided by the Sprites MCP server. The server is part of Sprites, a Claude marketplace plugin that lets Claude manage a user's sprites. According to the listing, a Sprite is a hardware-isolated execution environment for arbitrary code, also described as a persistent Linux computer.

```
exec
exec_kill
exec_list
```